Because an installation setting on an organization-owned plugin is addressed by plugin and target together, the Claude Enterprise Plugins API identifies a removed setting the same way, with no `id` field. A logger should record `plugin_id` along with `target`, which is `{"type": "organization"}` for the organization-wide setting and `{"type": "rbac_group", "rbac_group_id": "rbac_group_..."}` for a group. This response to `DELETE /v1/organizations/plugins/{plugin_id}/installation_settings/{target}` has the `type` value `plugin_installation_setting_deleted`.